A live customer-support widget occasionally edits earlier messages in a chat on Claude Sonnet 5.6. The developer has written a catch-and-retry wrapper that strips Claude's reasoning by hand whenever a request fails, and he wants the API to make that choice for him.

The Claude API setting for this is `prefix_mismatch_behavior`. On models with preserved thinking, which decides whether returned thinking blocks are usable, a block fails the prefix check when `system`, `tools` or an earlier message has changed. `prefix_mismatch_behavior` selects what happens then: either the request gets a 400 error, or the API drops the failing blocks.

Choosing the drop behavior replaces his wrapper, though dropping thinking has a cost. The response's `input_transformations` field lists the blocks that were dropped or let through. He can avoid the failed check in the first place by only adding to the conversation.